**Risks of lasting approvals in the local Microsoft 365 connector**

Lasting approvals, such as **Allow for all tasks** or **Always allow** in Claude Desktop 20.12914.0 or later, let Claude call a local Microsoft 365 connector write tool repeatedly. The risk is that text Claude reads, such as an email, can lead it to use the approved tool again with nobody asked. The eligible tools include ones that delete mail and files, create mail filters, and make sharing links. The approval stays when the user disconnects the connector or signs in with another account.